Docfarm, a plugin in the Claude marketplace, turns content built with Claude into a link. According to its listing, web pages, slides, proposals and dashboards are converted instantly into a secure, trackable link. The listing adds that users can command Claude to generate documents into a permanent, shareable URL, so the output of a chat ends up at a lasting web address.